High quality, thorough testing, and relevance to what the server is for: these are the three properties that a developer building a Model Context Protocol (MCP) server should aim for when writing reusable message sets for clients to invoke. Such message sets, made of user and assistant messages, are the server's MCP prompts, and each one should fit the server's purpose.